**Who can see what Claude Tag posts in a channel thread?**

*New here. If I start a thread with Claude in our team's Slack channel, is it just between the two of us?*

No, treat it as public to the channel. With Claude Tag, the feature that lets you tag Claude in from Slack, you should assume that every member of the channel can read the thread. That covers more than your opening message: the checklist for the task and the results Claude posts are readable too. This visibility is useful for team work, since colleagues can steer and build on what they see. If the matter is personal, keep it out of the channel and put it in a DM instead.